To show a model the answer format for sorting customer emails, Wei Ling pasted five solved items from her answer key into the top of the prompt. Those same five emails are also among the ones being scored.

Anthropic's eval-audit-and-sweep skill, in the anthropics/cwc-workshops repository, checks for this under the name label leakage. Its audit guide has Claude look for the expected answer, or a near-paraphrase of it, anywhere the model can see. The places listed are the prompt, the few-shot examples (solved samples included to guide the model), the system message, a tool description, or a file the agent can read. The guide notes that leakage is especially common in few-shot setups assembled by copy-pasting from the golden set, the collection of reference answers, which is how Wei Ling built hers.